Cowork scheduled tasks are covered by the Compliance API through its remote session list, the read-only listing of sessions that run in the cloud. Cloud runs of these tasks come back in that list, and tasks that users set up in the unified Claude experience count among them. Claude Code cloud scheduled tasks are treated differently: most of their runs are absent from the list. The session endpoints serve Claude Enterprise organizations only and need a Compliance Access Key with the `read:compliance_user_data` scope.